Trying to switch off an old API key, the developer of a language-flashcard app typed `export ANTHROPIC_API_KEY=""`. She expected `ant`, Anthropic's command-line tool for the Claude API, to move on to the profile that `ant auth login` had saved for her. It did not.

`ant` resolves credentials in a fixed order where the first match wins, and `ANTHROPIC_API_KEY` holds the first slot. An empty value still wins that slot, so the request authenticates with an empty key and the profile goes unused. Blanking the variable differs from removing it: the variable has to be unset. For a single command, that looks like this:

```sh
env -u ANTHROPIC_API_KEY -u ANTHROPIC_AUTH_TOKEN ant models list
```

The prefix also removes `ANTHROPIC_AUTH_TOKEN`, which overrides profiles in the same way. To check the result, she can run `ant auth status` behind the same prefix and read which source won.